An architect at an insurer has found a gap in the Model Context Protocol (MCP) that colleagues at several other firms also recognize. She has looked through the community's Working Groups (WGs), which hold delegated technical decision-making, and none covers it.

The MCP Financial Services Interest Group (FSIG) helps incubate a new Working Group in this case. The conditions matter: the problem has to be widely acknowledged and broadly relevant, it needs a clear potential deliverable, and no existing WG may already cover it. FSIG then gathers interest from other Interest Groups and the wider community, finds potential contributors, and assembles a clear problem statement. These support a proposal for a WG, made through MCP group governance and under the group formation rules. She can help by stating the problem clearly, naming the deliverable, and offering herself as a contributor.